Priya runs an online shop selling kitchenware. Her product listings were written by different people over several years, and she wants them all cleaned up without editing hundreds of pages by hand.

Anthropic's Small Business plugin, kept in the anthropics/knowledge-work-plugins repository on GitHub, covers this job. Its `seo-ai-visibility` skill includes a reference file, `reference/catalog_refresh.md`, that describes a bulk product pass for online stores. The pass has three parts. Claude scores every product, rewrites the worst ones, and applies the changes in batches that the owner approves.

To get the plugin in Claude Code, Priya would run:

```bash
claude plugin marketplace add anthropics/knowledge-work-plugins
claude plugin install small-business@knowledge-work-plugins
```

In Cowork, she would install it from claude.com/plugins instead. After that she describes what she needs in plain English, and the plugin's router picks the skill.